**Q: My `/code-review` output in Claude Code has no "Important" tags anymore. Does that mean nothing it found really matters?**

It means the opposite. Claude Code 2.1.347, from December 14, 2026, removed the "Important" label from `/code-review` findings because any finding with no label is important. An unlabeled finding shouldn't be skipped as a minor remark.

The same release changed which findings do carry a label: those about security, and those about your `REVIEW.md` file. If you or your teammates were in the habit of scanning a review for the word "Important" and ignoring the rest, that habit no longer works from 2.1.347 on, since the word is gone and the unlabeled findings are the ones it used to mark.